Warehouse stock counts reach a restocking assistant through an external tool server at `mcp.example.com`. The developer expected any network trouble to show up when the agent first asked for stock levels, but the session never even starts.

Claude Managed Agents (beta) checks this at session creation. In a cloud environment with `limited` networking, `allow_mcp_servers` defaults to `false`. While it stays there, an agent that declares an MCP server whose host is absent from `allowed_hosts` causes session creation to fail with a 400 error.

Either of two changes fixes it. Add the server's host to `allowed_hosts`, or set `allow_mcp_servers` to `true`, which permits the MCP server endpoints configured on the agent. The first option in the Python SDK:

```python
environment = client.beta.environments.create(
    name="restocking",
    config={
        "type": "cloud",
        "networking": {
            "type": "limited",
            "allowed_hosts": ["mcp.example.com"],
        },
    },
)
```

The same check covers agents that this agent can delegate to.